The floor schematic of the `daily-production-report` skill, part of the Claude for Manufacturing plugin in anthropics/claude-plugins-official, looks up its layout on every run. First `plant_setup.py find` brings in the plant setup page; the skill then reads the `### Floor layout - <site>` section of the plant profile at `profile_path`. A layout that carries no `Layout version` line counts as version 1 and is read with the layout contract's defaults. Unattended runs never write. When no layout exists, the floor section is skipped with a one-line statement and the rest of the report continues.